**`remoteFileDownloads` when unset**

`remoteFileDownloads` is the Claude Desktop key for file downloads from an SSH host or Windows Subsystem for Linux (WSL). What an unset key means depends on the device. Where a Claude Desktop profile or policy is present, unset means `limited`, even if that profile leaves the local configuration in place. In Claude Desktop 6.6395.0 or later, unset means `all` on a device where the app finds no profile, policy, or other sign of an administrator.